Interpreting, decomposing and reasoning are the tasks that the Kepler team recommends handing to Claude. Two other kinds of work go elsewhere in the team's view: a query engine should handle retrieval, and a formula engine should handle computation. Kepler, which built the financial research platform Kepler Finance, sums up this allocation under the heading "Give Claude the right job" in Anthropic's April 30, 2026 article about the company.